To see where an executor model asked a stronger model for guidance in a Claude API conversation, a developer can look in the `messages` array, because each consult leaves two blocks there next to the rest of the history. First comes a `server_tool_use` block carrying `name: "advisor"`, and after it an `advisor_tool_result` block. This pair is the trace left by Claude's advisor tool, a beta feature as of Anthropic's May 13, 2026 guide to computer and browser use.